**Decision guide: three supporting skills in GL Reconciler**

GL Reconciler is a Claude marketplace plugin for general ledger reconciliation, found at claude.com/marketplace/plugins/gl-reconciler. The listing says that it "finds breaks, traces root cause, routes for sign-off," where a break is a difference that a reconciliation turns up between two sets of records. The questions below point to three of its skills, based on what the listing says each one does.

**Does a specific break need an explanation?**
Choose break-trace. This skill takes a reconciliation break back to its source transaction or posting. It works from the break row along the audit trail until it reaches the originating entry on each side, and it states what differs between them and why.

**Are the formulas in a spreadsheet in doubt?**
Choose audit-xls, which checks for formula accuracy, errors and common mistakes. Then decide on scope, since three are available:

- A selected range suits a concern limited to a few cells.
- A single sheet suits a review of one tab.
- The entire model suits a full audit, including financial-model integrity checks such as whether the balance sheet balances.

**Is a spreadsheet file needed when no Office app is open?**
Choose xlsx-author. It was written for managed-agent sessions in that situation. Instead of driving a live Excel workbook, it runs headless, meaning without an open application, and produces a .xlsx file on disk.